**Joining my Zoom Video SDK web session fails with "Session does not exist." What does that mean, and what other join errors should I expect?**

`Session does not exist` means the host hasn't started the session yet, so show a "waiting" message and retry. It is one of three common join errors for the Zoom Video SDK for Web listed by the partner-built Zoom plugin's video-sdk/web skill in Anthropic's knowledge-work-plugins repository. The second is `Invalid signature`: the JWT, the server-generated token passed to `client.join()` as the signature, is expired or malformed, and the fix is to generate a new signature. The third is `Permission denied`, which appears when the user denied camera or microphone access. In that case, request permission again.